The SonarQube plugin, made by SonarSource for the Claude plugin marketplace, includes six components: the SonarQube CLI (its command-line tool), an MCP Server, skills, hooks, slash commands and secrets scanning. After installation, `/sonarqube:integrate` walks the user through installing the CLI, authenticating, and wiring up the MCP Server and hooks.